**`haiku` and `opusplan` settings on resume**

Two values of the Claude Code `model` setting change how `claude --resume` and `--continue` pick a model. With `haiku`, a session saved on a Haiku or Sonnet model follows the model priority order rather than keeping its saved model. With `opusplan`, the mode that uses `opus` in plan mode and `sonnet` for execution, the same is true of a session saved on an Opus or Sonnet model. For example, once `haiku` resolves to Haiku 5.5, a session saved on Haiku 4.5 resumes on Haiku 5.5.